While testing a recipe-costing assistant for a restaurant chain, a developer notices two oddities. Claude opens the supplier price file before the unit conversion guide, the reverse of the intended sequence, and it skips the portion-size rules even though the main instructions mention them. The assistant uses an Agent Skill, a `SKILL.md` instruction file with additional bundled files that Claude reads only as needed.

Each symptom points to a different possible cause. When Claude reads a Skill's files in an order the author did not expect, the structure might be less intuitive than the author believed, so the organization of the files deserves another look. When Claude fails to follow a reference to an important file, the link might need to be more explicit or prominent. Here the developer rethinks the layout and turns the passing mention of the portion rules into a clear, visible pointer in `SKILL.md`.